**Code review question: one script sends `"agent": "agent_abc123"` to Managed Agents and another sends a whole object. Is one of them a bug?**

Neither is. `POST /v1/sessions` in Claude Managed Agents (beta `managed-agents-2026-04-01`) accepts both ways of referencing an agent. The short form is the agent's ID as a plain string:

```json
"agent": "agent_abc123"
```

The object form has three fields, `type`, `id` and `version`:

```json
"agent": { "type": "agent", "id": "agent_abc123", "version": 1 }
```

In the object, `type` is `"agent"`, `id` is the same ID that the string form uses, and `version` is a number, which only this form has room for. In both cases the ID comes from an earlier `POST /v1/agents` call, since a session needs an agent that already exists.